Priya, a finance officer at a city government, wants to know whether the parks department and the library system can draw on the same purchase of Claude. She also wonders whether one department could be funded from two purchases at once, and whether she can create the funding record herself.

Claude for government handles this through **billing accounts**. Anthropic sets them up, so Priya does not create them. Sharing works in one direction: several organizations can be linked to the same billing account, so parks and libraries can share one. The reverse is not possible, because each organization must be linked to exactly one billing account. If the shared account has a pool of seats, each entitling one person to use Claude, a tenant administrator splits that pool among the linked organizations on the **Seats** page in the tenant admin portal.